**Q: Frontier Code is one of Anthropic's benchmarks, isn't it?**

No, Frontier Code belongs to Cognition, the company that makes the autonomous AI software engineer Devin. Cognition built the benchmark to grade models because existing benchmarks kept rewarding code that passed tests but wouldn't survive a real codebase. Silas Alberti, Cognition's SVP of Research, calls it an "anti-slop" standard. It is one of a series of benchmarks against which Cognition evaluates frontier models, and the company used it to compare Claude Fable 5 with the prior Opus model.